Dmitri writes internal tooling at a logistics company. His download script allocates a buffer from the response's declared size and draws a progress bar against it, but when he pulls an Artifact's content from Anthropic's API, the size reads as missing and the script crashes.

The Download Code Artifact Content endpoint of Anthropic's Compliance API, `GET /v1/compliance/apps/code/artifacts/{artifact_id}/content`, streams the Artifact's current content as the response body. It sends that body in chunks and includes no `Content-Length` header, so there is no total to allocate against. Dmitri should write the chunks to disk as they arrive and read until the stream finishes. The `artifact_id` path parameter is a tagged ID such as `cart_abc123`.

```bash
curl https://api.anthropic.com/v1/compliance/apps/code/artifacts/$ARTIFACT_ID/content \
    -H 'anthropic-version: 2026-10-21' \
    -H "Authorization: Bearer $ANTHROPIC_COMPLIANCE_API_KEY" \
    -o artifact-content
```